When the `apr_` ID of a Claude Tag domain entry (a rule allowing or blocking hosts) is known, read that entry in Python by passing the ID and the Bundle ID to `domains.retrieve`. To find an ID or audit all entries, loop over `domains.list`: results arrive newest first, and the loop requests further pages as needed. Only Claude Enterprise organizations can call this beta Claude Tag API.

```python
client = anthropic.Anthropic()

one = client.beta.organization.claude_tag.bundles.domains.retrieve(
    "apr_01Tk7mWb4XcQ9dF2yLs8Vn3e",
    bundle_id="capp_011CZkZjLP1cWxj5EtMmdgbq",
)
print(one.match.hosts)

for entry in client.beta.organization.claude_tag.bundles.domains.list(
    "capp_011CZkZjLP1cWxj5EtMmdgbq"
):
    print(entry.id)
```